Putting a Claude Managed Agents (beta) agent on a timer from Python can begin with two plain values, the opening text event and the cron schedule:

```python
start = {"type": "user.message",
         "content": [{"type": "text", "text": "Run the weekly compliance scan."}]}
weekly = {"type": "cron", "expression": "0 20 * * 5", "timezone": "America/New_York"}
```

They are then passed, together with a name, the agent's ID, the environment's ID and the async tools setting, to the Python SDK method that creates scheduled deployments, `client.beta.deployments.create`:

```python
deployment = client.beta.deployments.create(
    name="Weekly compliance scan",
    agent=agent.id,
    environment_id=environment.id,
    async_tools={"type": "enabled"},
    initial_events=[start],
    schedule=weekly,
)
```